Initialization errors and auth/signature mismatches are two of the four failure domains, or groups of failures, in the Android Lifecycle Workflow for the Zoom Meeting SDK. According to that guide, initialization errors come from SDK state, app config or package conflicts. Auth/signature mismatches come from an expired token, a role mismatch or a malformed payload. The guide belongs to the Zoom plugin, a partner-built Claude plugin in Anthropic's knowledge-work-plugins repository.